**I'm a bit nervous about typing /actvox-setup in Claude. Will it go and build a whole ActVox workspace before I've seen the plan?**

It waits for your approval before building. The /actvox-setup command, one of three slash commands in the ActVox plugin for Claude, runs in a set order. First it interviews you about how your team works. It then proposes a structure for the ActVox workspace, and it builds that structure after a yes from you. The plugin's marketplace listing words it this way: "Interview the user about how the team works, then propose an ActVox workspace structure and build it after a yes."